Rule R4 in the math reference of Anthropic's `k12-lesson-differentiation` skill governs scaffolds, the supports given to below-level students. It states: "Scaffolds support thinking without revealing answers. NEVER answer-revealing hints. NEVER keyword strategies." A keyword strategy teaches students to act on a trigger word in a problem, as in "Look for 'together' — that means combining". The rule lists this as a failure mode because it undermines standards that test against shortcuts, so Claude is told to keep it out of differentiated lessons.